A chess-coaching app wants Claude to reason through a position, consult an engine tool whose results come back in their own format, and finish with a small JSON object holding the best move and a short explanation. The developer hesitates to add a schema, fearing that it would squeeze the reasoning into those two fields or clash with the engine's results.

Neither happens with JSON outputs, the structured outputs feature on Claude Platform that is set through `output_config.format`. The response schema applies only to Claude's direct output. Tool calls, tool results and thinking (Claude's reasoning ahead of its answer) are outside its reach. A supported model such as `claude-opus-5-6` can think freely and still produce structured output in the final response.

Because the schema skips tool calls, validating the inputs sent to the engine is a separate job, handled by strict tool use (`strict: true` on the tool).